Ten minutes before a training session, Adaeze notices that the sales team's Claude plugin is a version behind. The corrected version is already on the repository's default branch. A developer offers to push an empty commit to nudge things along.

No dummy push is needed. For a plugin rolled out through organization settings on claude.ai, on a Team or Enterprise plan, the **Re-sync** action syncs the plugin marketplace right away. The marketplace is the repository that lists the plugin, and members get whatever version its default branch holds without waiting for a push.

An Owner is the person who selects **Re-sync**, and Adaeze is one. She opens **Organization settings > Plugins & skills > Marketplaces**, opens the menu in the marketplace's row, and selects **Re-sync**. Some menus show **Check for updates** in its place.